A demand letter arrives on Friday afternoon, and the paralegal who handles intake has to open a new file for it in Mitratech TeamConnect. Normally she retypes the details by hand.

With the Mitratech Legal plugin she can hand part of that work to Claude. According to the plugin's Claude marketplace listing, Claude can prepare a new TeamConnect matter from a document such as a complaint or demand letter, and it can also create records and update fields. She asks Claude to prepare a matter from the letter, and if a field later needs a new value, she asks for that update too. The listing adds a condition that applies here: Claude asks for her approval before any tool that creates, changes or deletes a record in TeamConnect.